Edits requested through Claude with the Descript plugin land in a Descript project, so the person who asked for them can open that project afterward and complete the work by hand. The Claude marketplace listing for Descript, a video and podcast editor, names what carries out each of those edits: Descript's AI editor, called Underlord.